**Q: Weird one. When I retrieve a memory from the Claude API I get its text back, but when I list or update memories the text isn't there. Is that a bug?**

That's the default behavior of the optional `view` query parameter, typed `BetaManagedAgentsMemoryView`, on the Claude API's beta memory store endpoints. It decides whether a `memory` or `memory_version` object in the response carries its `content`.

The default depends on the kind of operation. Retrieve calls use `full`, while list, create, and update calls use `basic`. If you want the content from a list, create, or update call, set `view` to `full` yourself. Keep in mind that a list operation with `full` returns no more than 20 items per page.